**Sorting model failures into the right bucket**

Samuel reports reliability numbers for a legal-drafting product built on Claude Managed Agents. His spreadsheet has one column called "model problems", and the team wants to know how many were capacity, how many were rate limits, and how many were something else.

The `error.type` on each `session.error` event already splits them three ways:

- `model_overloaded_error`: the model is currently overloaded. It is emitted after automatic retries are exhausted.
- `model_rate_limited_error`: the model request was rate-limited.
- `model_request_failed_error`: a model request failed for a reason other than overload or rate-limiting.

All three include a `message` and a `retry_status` telling the client what to do next. He can collect the events from the Claude API's beta List Events endpoint with `GET /v1/sessions/{session_id}/events?types[]=session.error` and group them by `error.type`.